**Q: We have a plugin with a hook that stops risky shell commands. Since Claude Desktop copies plugins over to the SSH host, that hook protects remote sessions too, right?**

You can't count on it. Claude Desktop does copy plugins to the remote machine for SSH sessions, but it omits some plugins' hooks when it does so.

For a plugin's hook to block actions in SSH sessions, an administrator defines that hook in Claude Code's managed settings on each remote machine. Every host that people connect to needs it, because Claude Code in an SSH session reads the managed settings of the machine where it runs. Even when defined there, the hook runs under each user's own login, so users can get around it.